With an exam two weeks away, a nursing student has built up a long summary of pharmacology topics in a Claude chat. The summary is written in markdown, text with formatting marks in it, and she would rather revise from a cleanly laid-out document than from raw markup.

The Goodnotes listing in the Claude marketplace states that Goodnotes renders markdown content as formatted rich text documents; the listing's own wording is "beautifully formatted rich text documents". Of the three tools it lists, the one named for this is `create_markdown_text_document`. After adding Goodnotes to Claude from the listing, the student can have her markdown summary turned into a rich text document. The listing describes the files Goodnotes produces as editable, so she can keep changing the notes in the Goodnotes app.